A minor observation or a systemic finding: in an audit, the difference can be whether a defect came back after its corrective and preventive action (CAPA) was closed. A return of that kind means the fix failed, was never really put in place, or treated only a symptom, and it alters both the next steps and the people who must be told. That is the position of `ncr-writeup`, the nonconformance report skill in Anthropic's Claude for Manufacturing plugin, which rates it materially more serious than a first occurrence.